**Code Review: A Token in Agent Memory**

*Change under review:* a Python setup script creates a Claude Managed Agents memory store (public beta), and the author plans to have the agent save a deployment token there so later sessions can reuse it.

```python
store = client.beta.memory_stores.create(
    name="Deploy Notes",
    description="See team wiki.",
)
```

**Blocking: the token.** Credentials, API keys and tokens never belong in a memory store. A store persists across sessions, and its memories come back verbatim in future contexts. A token saved once would therefore be replayed into every later session that mounts this store. Put it in a vault as an `environment_variable` credential.

**Blocking: the earlier test run.** The author mentions that a trial session already wrote the token to a memory in another store. Cleanup takes two actions. Delete the memory, then redact the affected memory versions. The second action matters because each mutation to a memory leaves behind an immutable version (`memver_...`), a snapshot marked `created`, `modified` or `deleted`. That history is what supports auditing and rollback, and redaction is the tool for versions that captured the secret.

**Please revise: the description.** "See team wiki." is a note to a human. The `description` is passed to the agent to tell it what the store contains, so it should speak to the model. Something in this style does the job:

```python
store = client.beta.memory_stores.create(
    name="Deploy Notes",
    description="Deployment conventions and project context.",
)
```